`AnthropicBeta::ContextManagement2025_06_27` is an example of the value that `add_beta()` accepts in the Anthropic Rust SDK (beta). `add_beta()` is a method of the params builder, so the beta is named on the request itself:

```rust
let params = MessageCreateParams::builder()
    .model(Model::ClaudeOpus5_6)
    .max_tokens(1024)
    .messages([question])
    .add_beta(AnthropicBeta::ContextManagement2025_06_27)
    .build();
```

Send these params with `client.beta().messages().create(params).await?`, and use the types in `anthropic::types::beta`, such as `BetaMessageParam` for `question`.